`Variant.metrics` maps metric ids to numbers for one compared version in a hillclimb/v2 `state.json`, and it is reserved for summary-only metrics.

```ts
metrics?: { [metric_id]: number }
```

If a metric also appears in `examples[].results`, the per-example rows of the eval set, its entry in this map is ignored. The hillclimb report UI derives values for such metrics from the rows themselves.